**Blocked domains in Claude Tag**

A blocked domain stops outbound requests at Agent Proxy, the network boundary around the sandbox where Claude Tag works on Slack channel tasks. When a request's destination is a blocked domain that applies to the channel, the proxy blocks the request. There is one exception: a domain entry or a connector at a narrower scope can allow that destination, and then the block does not stop it.